**Is there a Claude plugin that helps with writing proposals and getting them signed?**

The Claude marketplace lists a plugin named "Proposal & eSign Proposals - Automations.app", made by Automations.app. Its listing says it writes business proposals and marketing proposals, drafts contracts and client documents, and prepares them for e-signature. On the signing side, Automations.app's listing describes three more jobs: planning signature fields and signing order, reviewing signed PDFs, and identifying when eIDAS requirements need a closer look. That last job is described as spotting when a closer look is needed, so the plugin's stated role there is to raise the question. The marketplace page has an "Add to Claude" button.